Analytics for a tide-and-weather service for sailors show visitors leaving at the "choose a password" screen. The service also has a connector in Claude, and the developer dreads maintaining a different login experience there.

Both problems point to signing in with Claude, a beta feature of Claude Platform. New users sign up with their Claude account instead of creating a separate login, which reduces drop-off at sign-up. That same account works from the connector and from the app or website, so a sailor who joined in Claude can open the site with one login. The developer registers one OAuth app for both places and adds a Claude sign-in button to the login page. Another login method should remain available for every account, because some people in Claude Enterprise organizations can't sign in with Claude.